**Q: I found a handy helper while digging through the Anthropic Python SDK's code. It isn't documented anywhere, but I can import it fine, so it counts as public API and is stable until the next major release, right?**

No. Being importable doesn't earn that helper any stability promise. The `anthropic` package generally keeps to Semantic Versioning (SemVer), which reserves breaking changes for major versions, but it carves out library internals that are technically public yet not intended or documented for external use. Those internals may change in backward-incompatible ways in a minor version. Code that depends on your undocumented helper could therefore break after a minor upgrade, with no major version bump to warn you. If you can, build on the SDK's documented interface, such as `client.messages.create()`.